**What Claude sees when a Go handler refuses a call**

*Handler says no, returns an error. What reaches Claude? Does the action still happen?*

With the Claude API Go SDK's beta tool runner, `BetaToolRunner`, an error returned from an approval check in your handler is sent back to Claude as a `tool_result` block with `is_error: true`. A `tool_result` is the block that reports a tool call's outcome, and the flag marks that outcome as an error.

The action does not happen, provided the check sits before the work in the handler. For a `send_email` tool, this line ends the handler before anything is sent:

```go
return anthropic.BetaToolResultBlockParamContentUnion{}, fmt.Errorf("denied by the user: %s", input.To)
```

You don't build the result block yourself, since the runner appends tool results to the conversation.